`UnsupportedProtocolVersionError` uses code -32022 in Model Context Protocol (MCP) specification version 2026-07-28, and the constant for that code is `UNSUPPORTED_PROTOCOL_VERSION`. It is returned when the protocol version of a request is unknown to the server or unsupported by it. The unsupported case includes a known experimental or draft version that the server has chosen not to implement. For HTTP, the status code of the response MUST be `400 Bad Request`.